**Postmortem: the report job that never started its tool**

*System:* a client for Claude Managed Agents (beta, header `managed-agents-2026-04-01`) with async tools enabled, the setting under which an agent keeps working while its tool calls run.

*Symptom:* the agent called a custom tool that exports sales data, and the client didn't start the export.

*Cause 1: waiting for idle.* The client began tool calls only after `session.status_idle`. Under async tools the session remains `running` as long as other work continues, so an idle event for a given call, or a webhook for it, might never come. The client now holds an event stream open and reacts to each call's own event.

*Cause 2: batching.* A later patch collected three calls before answering any. The server can hold back a call until the client answers other calls, so the third didn't arrive. Each call is now answered without waiting for more. We also audited the handlers so that every custom tool of the agent, and every call that can need confirmation, has one.

*Regression during the fix:* one export ran twice. With nothing else active, the session went idle with `requires_action` and listed the call's event ID in `event_ids`, and the old idle handler launched it again. An idle event can name a call already underway, so the client now runs each call once and ignores such events for calls it has started.

*Open follow-up:* our dashboard treats `running` as healthy. A model refusal or an error can stop the agent while the short scripts from which it makes tool calls stay open, and those scripts can keep the session `running`.